A developer at an education startup is wiring a "Submit" button into an internal tool so that reviewers can send Anthropic their verdict on a case. She asks whether reviewers can send a rough draft now and fix it later. With the Claude Platform's beta Compliance API, a response is final. The Respond to Review Case endpoint sends the caller's conclusion on a review case:

```
POST /v1/compliance/review/cases/{case_id}/respond
```

A response closes the case, and a closed case can't be reopened. The button should therefore fire only once the reviewer has settled on the conclusion, because sending it ends the case for good. Before responding, her tool can read the case with Get Review Case, `GET /v1/compliance/review/cases/{case_id}`, using the same `case_id`.